`previous_message_id` is the field that links one request to the next in Claude API cache diagnostics. It sits in a `diagnostics` object sent with every request. The first request sets it to null:

```json
{"diagnostics": {"previous_message_id": null}}
```

Each later request sets it to the previous response's `id`. The response returns its own `diagnostics` object naming where the two requests diverged. This is the first tool to use when localizing a prompt cache-breaker, and it requires no payload logging. Only some platforms offer it; elsewhere, diff the request payloads.